**Annotated listing: the `pdf-processing` Skill file, part by part**

Below is Anthropic's example of the "high-level guide with references" pattern for Agent Skills. A Skill is a directory of instructions for Claude, and `SKILL.md` is its main file.

````markdown
---
name: pdf-processing
description: Extracts text and tables from PDF files, fills forms, and merges documents. Use when working with PDF files or when the user mentions PDFs, forms, or document extraction.
---

# PDF Processing

## Quick start

Extract text with pdfplumber:
```python
import pdfplumber
with pdfplumber.open("file.pdf") as pdf:
    text = pdf.pages[0].extract_text()
```

## Advanced features

**Form filling**: See [FORMS.md](FORMS.md) for complete guide
**API reference**: See [REFERENCE.md](REFERENCE.md) for all methods
**Examples**: See [EXAMPLES.md](EXAMPLES.md) for common patterns
````

*Frontmatter.* The `description` states three capabilities (extracting text and tables, filling forms, merging documents) and then the situations that call for the Skill.

*Quick start.* Three lines of Python are the only inline code. They open `file.pdf` with pdfplumber and pull the text from the first page.

*Advanced features.* Form filling, the method reference and the usage examples are links rather than content. Claude opens each linked file only when it needs that material.

*Link depth.* All three links start in `SKILL.md`, so references stay one level deep. Depth matters because Claude might preview a file that it reaches through another referenced file, using a command such as `head -100`, and end up with incomplete information. Anthropic's counterexample is a chain in which `SKILL.md` links `advanced.md`, which links `details.md`, where the actual information sits. The recommended alternative has the same shape as the listing above: basic usage inside `SKILL.md`, followed by labeled direct links such as `**Advanced features**: See [advanced.md](advanced.md)`.